**Q: The test page on claude.ai passed, and our connector's status now reads Live. Is a second round of testing really needed, and with which account?**

Yes. Once the **Continue with Claude** dialog box (part of the Signing in with Claude beta) appears for your listing, test from the listing itself. Pick a Claude account on a Free, Pro, Max, or Ultra plan that has neither your connector nor an account in your product, and use a browser that isn't logged in to your product. Add the connector from the listing, click **Continue with Claude**, and complete the connection. The pages should match those from the test page. For another run as a new user, remove the connector from Claude, delete the test account in your product, and log out.